**Are there kinds of cloud accounts where I should check with Anthropic before linking them in the Verification Portal?**

Yes. Contact your Anthropic account team before you link if any of these describes the account:

- It already has zero data retention (ZDR) or a data retention exemption.
- Another of your Anthropic organizations uses it, for example the organization behind Claude Models on Google Cloud (Anthropic managed) or the one behind Claude Platform on AWS.
- It is an AWS GovCloud (US) account, or the standard account associated with one.

The same advice holds if you offer ZDR to your end customers. Checking early matters because you can't unlink the account yourself once the link exists.